Format, required content and quality floor are the three areas to cover when writing first-draft grading criteria for an outcome, a grader-scored task in Claude Managed Agents (beta). For a sales report, format might be "delivered as one Markdown file", content "lists revenue for each region" and the floor "totals equal the sum of their rows". Between 5 and 10 concrete criteria is the target size. A draft built this way from the task description, and labeled for tuning, is the starter rubric for `user.define_outcome`.